Harbor staff use a marina's berth-planning assistant in bursts throughout the day. The developer hard-coded a guessed timeout to decide whether a returning user can pick up the earlier working session.

The Claude Messages API reports this information itself. The assistant uses Agent Skills, folders of instructions and scripts that run inside a code execution container. The response includes a `container` object with two values to read: the container's `id` and its `expires_at` timestamp. In the Python SDK:

```python
container_id = response.container.id
expires_at = response.container.expires_at
```

The app can save both values with the user's session and drop the guessed number. To reuse the container, the next request sends the saved ID as `id` in its `container` parameter, next to the `skills` list, and includes the code execution tool (`code_execution_20250825`) in `tools`.